**Decision guide: choosing among three Managed Agents quickstarts**

Anthropic's claude-quickstarts repository offers several starting points for Claude Managed Agents. Three of them suit quite different goals.

**If analysts will ask many questions of one set of documents, start from Managed Agents: Knowledge Wiki.** This deal-room project distills the corpus once, through one dynamic workflow run that extracts, resolves and consolidates, and stores the result as a versioned memory-store wiki. The claude-quickstarts README states that repeated analyst questions are answered from the wiki with provenance on every fact and at a lower per-question cost than raw-document search. A real M&A data room, fetched from public SEC EDGAR filings, serves as the worked example.

**If your agents already exist and you want to reach them from a Claude app, start from Managed Agents: MCP Server (TypeScript).** It presents the Managed Agents Sessions API as nine tools over stdio or Streamable HTTP. Claude Desktop, Claude Code or claude.ai can then list the workspace's agents, start a session, send a message and wait for the reply.

**If you want to build a web app directly on a session, start from Managed Agents: Road Trip Planner.** This national-park trip planner uses Next.js without a chat framework or a database. One screen demonstrates four API features:

- `event_deltas` on the session event stream, for token-by-token streaming
- `injection_location`, for injecting vault credentials at a specific request location
- `agent_with_overrides`, for a per-session model override
- a `multiagent` coordinator, which hands its draft to a reviewer agent in a session thread